While tidying up after a month of testing, the developer of a board-game rules assistant notices that old agent conversations are still there. He had assumed that running the sandboxes on his own machine meant that nothing lingered once a run ended.

The behavior is expected in Claude Managed Agents, a beta on the Claude API. Sessions are stateful resources, and a session's transcript persists until you delete it. To clear out the test conversations, he has to delete them himself.

Managed Agents is also not eligible for zero data retention (ZDR). There is a single exception: self-hosted Managed Agents under Legacy ZDR. Both conditions are part of that exception, so self-hosting alone does not make a setup eligible, and Managed Agents on a cloud environment falls outside it.